**Do I need to sign in? A decision guide for the Domino's India plugin for Claude**

The Domino's India plugin, found in the Claude marketplace on claude.com, is an ordering MCP (Model Context Protocol) integration that lets users discover, customise and order Domino's food while staying in their conversation with Claude. Three questions settle whether it can be used and whether authentication is needed.

**1. Are you in India?** If not, the plugin does not apply. Its listing marks it as India only.

**2. Do you only want to see the menu or find a store?** These two tasks may work with no sign-in. The listing's wording is "Menu browse and store lookup may work without sign-in," which allows for unauthenticated use without promising it.

**3. Does the task involve a transaction or your personal data?** Then authentication is mandatory. All transactional and personal-data tools need an OTP-authenticated session, where OTP means one-time password.

These rules govern a set of 15 tools, listed here in alphabetical order:

- browse-menu
- get-applicable-promos
- get-loyalty-menu
- get-product-recommendations
- get-recent-orders-for-reorder
- get-saved-addresses
- get-wallet-balance
- initialize-shopping-cart
- manage-auth-otp
- manage-loyalty-enrollment
- order-status
- place-order
- refresh-auth-token
- resolve-delivery-store
- track-live-order

The listing states the sign-in rule by category (menu browsing and store lookup on one side, transactional and personal-data tools on the other) and does not label each of the 15 tools individually.